**Worked Example: Matching Certification Study Tasks to Kuliko AI Tools**

Consider a learner with a certification to prepare for and a set of typed notes. Certifications are one of the goals that Kuliko names for its Kuliko AI plugin in the Claude marketplace, alongside exams, interviews and presentations. Kuliko says that the product serves someone reviewing a single chapter as well as someone mastering an entire course. The steps below pair the learner's tasks with the plugin's tools, going by the tools' names.

1. **Set up a subject.** The learner needs a place for the certification material. Two tools deal with subjects: `list_subjects` and `create_subject`.

2. **Add the notes.** The tool named for making a new text document is `create_text_document`.

3. **Find and read existing material.** For documents already in the Kuliko study library, the plugin has `list_documents`, `get_document` and `get_document_text`.

4. **Generate study aids.** The generation tool is `generate_learning_resources`, and its companion for listing is `list_learning_resources`. The study aids that Kuliko advertises are flashcards, quizzes, summaries and mind maps.

5. **Save material.** Three tools are named for saving, one for each kind of item: `save_flashcards` for flashcards, `save_notes` for notes and `save_html_artifact` for an HTML artifact.

These steps cover eleven of the plugin's tools. Six belong to the subject and document group, and five belong to the group for generating, listing and saving study material.